**Three `axt-verify` flags for archived checkpoints**

`--save FILE`, `--from FILE`, and `--from-trusted` let `axt-verify` work with an archive of checkpoints, the signed statements that commit to all entries in the Access Transparency transparency log (beta).

- `--save FILE` writes out, verbatim, the checkpoint the run verified.
- `--from FILE` makes the log prove on a later run that it still extends that checkpoint.
- `--from-trusted` takes the place of `--from` when the key that signed the archived checkpoint has since rotated out.